A Slack channel that shows up in a single workspace may still be treated by Claude Tag as shared across workspaces: that is the case when it was created at the Enterprise Grid organization level. The distinction matters for Federated agent access. In a channel shared across Grid workspaces, though not with another company, attaching the bundle directly doesn't help and having no guest doesn't help. Federated connections are unusable there whenever the guest setting is **Channel only**.